**Q: We run Claude Opus 5.6 and Claude Sonnet 5.6 side by side. One starting effort for both, or different ones?**

The same one: `medium`. It's the default for both models, and the recommendation for each is to begin there, set it explicitly, and then test other levels on your own tasks. In the Python SDK with the Messages API, that means passing this argument to `client.messages.create`:

```python
output_config={"effort": "medium"}
```

Effort determines how many tokens the model spends, so testing tells you where to settle. For Claude Opus 5.6, use `low` wherever quality holds, and go to a higher level only where the gain in quality is worth the cost.